Claude Code shipped with a bundled source of current reference material for writing Messages API and Claude Managed Agents code, spanning eight languages, as announced on April 29, 2026. The same material is open source and packaged as an Agent Skill, so it can also be obtained on GitHub at `skills/claude-api` within `anthropics/skills`. Anthropic named it the Claude API skill.